A bookkeeper at a small trading desk has a spreadsheet that maps wallet addresses to counterparty names, and some rows also carry labels such as "Exchange". She wants to know what happens to each line when Claude loads it.

The tres-import-contacts skill, part of the TRES Finance plugin for Claude Code, handles every validated row with up to two GraphQL mutations, which are API calls that change data. The first, `setCustomAccountName`, sets the contact name. The second, `setCustomAccountNameLabelTags`, sets the tags and runs only if the row has tags.

A row with the name "Binance Hot Wallet" and the tag "Exchange" therefore produces two calls. A row with a name and an empty Contact Tag cell produces one call, for the name alone. Both mutations go through the `execute` tool of the user-tres-finance MCP server.